After every phone runs a current app version, can typed search terms still reach logs outside your key? On Claude Enterprise with customer-managed encryption keys (CMEK), they might. The update is the remedy for chat search, which stops using the request URL for its terms at version 1.261123 of Claude for Android and version 1.260916 of Claude for iOS. Searches by item name are a distinct case that sends terms in the URL. The side menu's search panel in the mobile apps is one of these name-lookup search boxes.